**I'm nervous about rolling things up in TRES Finance. Once hundreds of small entries become one daily line, the originals are gone, aren't they?**

They are not. The tres-rollup-rules skill in the TRES Finance plugin for Claude Code states that a rollup is non-destructive. A rollup rule consolidates repetitive sub-transactions into a single aggregated entry per interval, daily or monthly, for cleaner ERP integration, but the original raw sub-transactions are always preserved. You can still see them in the Rollup Breakdown report. If you roll up a wallet's gas fees into a daily entry, for example, the individual fee sub-transactions behind that entry remain visible in that report.